**Q: Does hookify ship with a ready-made rule for stopping rm -rf, or do I have to write my own?**

It ships with one as an example. The hookify plugin, kept in the GitHub repository anthropics/claude-plugins-official, creates custom hooks from lightweight markdown configuration files, so there is no need to edit `hooks.json`. Among its files is `plugins/hookify/examples/dangerous-rm.local.md`, which defines a rule called `block-dangerous-rm`. That rule is aimed at dangerous `rm -rf` shell commands, and it blocks them. If you want to see what a hookify rule for a destructive command looks like before creating your own, `dangerous-rm.local.md` is a short, complete illustration: a few lines of settings at the top and a warning message underneath.